Two tools report why replayed thinking stopped verifying in a Claude API conversation: the diagnosis header from the API and the `prefix_diff.py` script, which prints attribution lines showing what changed between requests. Their reports line up because both name the cause with the same term. If a plugin connected late and a tool appeared in `tools`, each of them says `tool_set_changed`, with the accompanying kind `tools_changed`. That shared term is called the `pattern`, and the value that travels with it is the `kind`.